Tomás, a survey analyst, packed up his Claude Desktop work on an old laptop that had not been updated in a long while. His total data was only a few gigabytes, yet one project arrived on the new machine without its 300 MB of spreadsheets.

The likely cause is the version on the old device. In Claude Desktop on third-party (3P), an export saves the user's data to a zip file for import on another device. Versions before 6.6395.0 apply a 100 MB limit to three sets of files: a project's files, a session's attached files, and a session's output files. Any set that totals more than 100 MB is left out.

Tomás should update Claude Desktop on the old laptop and export again. The overall export limits of 20 GB and 5,000,000 files still apply.